**Messages older than the read feature, and messages never stored**

Some flagged messages were sent before Safety Cases API message reads became available on Claude Models on Google Cloud (Anthropic managed) or Claude Platform on AWS, and others have no stored copy. Both are possible reasons for a 404 that doesn't go away on those platforms. Code that reads messages should expect the second kind to show up in either form, as that 404 or as a response whose `details.content` is `null`.